The console on a self-hosted Claude Managed Agents server signs people in through an application in the organization's identity provider. It uses the application that was registered for terminal login, the flow in which developers run `cma-server-admin login` and then use the `ant` CLI under their own identity. Console sign-in has further setup of its own to finish after that registration.